**Error: "This promotion is not available for your account"**

*Got this message trying to apply a Claude promo. Meaning?*

That message tells you that your Claude account is ineligible for the promotion. It has two possible causes: you are an active paid subscriber right now, or you have been a paid subscriber in the past. Either one is enough to produce "This promotion is not available for your account." The rule behind the error is that Claude coupons and promotions are generally only offered to people trying a paid plan for the first time, so the thing to look at is your account's subscription history, both current and earlier.